"Spend limit" and "rate limit" name two Claude API controls with different units. A spend limit is counted in money and fixes the highest cost that an organization may incur for API usage in a month. A rate limit is counted in requests and fixes the largest number of API requests that the organization can make over a defined period of time.